# Upgrade notes: behavior that changed in Claude Code 2.1.140 to 2.1.142

Some releases add commands you must choose to run. The five changes below altered existing Claude Code behavior, so they affected anyone whose setup already matched the condition.

**2.1.140 (May 12, 2026)**

- The Agent tool's `subagent_type` matching began ignoring case and separators. A value of `"Code Reviewer"` resolved to `code-reviewer`.

**2.1.141 (May 13, 2026)**

- Background agents launched through `/bg` or `←←` kept the current permission mode, where they had previously reverted to default. The daemon also began retiring empty idle background sessions left over from `←` after 5 minutes.
- On Bedrock, a configured `awsCredentialExport` always ran. It had been skipped whenever ambient AWS credentials resolved, and the change fixed authentication for cross-account access.

**2.1.142 (May 14, 2026)**

- Fast mode moved from Opus 4.6 to Opus 4.7 as its default model. Users who wanted the earlier model could pin fast mode to Opus 4.6 with this setting:

  ```bash
  CLAUDE_CODE_OPUS_4_6_FAST_MODE_OVERRIDE=1
  ```

- A plugin with `SKILL.md` at its root and no `skills/` subdirectory was surfaced as a skill.

The permission change deserves attention before backgrounding a session, because from 2.1.141 the mode active at that moment was the one the background agent carried.